# Counting rounds and requests in MCP elicitation

Elicitation is the part of the Model Context Protocol (MCP) that lets a remote server ask the person using Claude for input in the middle of a tool call. Each request is either a form, which Claude builds from a schema the server sends, or a link, which the person opens in a browser. The rules here apply to specification version 2026-07-28.

## The round

A server asks by returning an `input_required` result. When the person answers, Claude calls the tool again. The result and the call that answers it together form one round. A single result can carry more than one request, so rounds and requests are counted separately.

## Three ceilings in a chat conversation

In a Claude chat conversation, three counts bound how much a server can ask during one tool call:

| What is counted | Keep to | What can happen past it |
| - | - | - |
| Requests in one `input_required` result | Four | Claude can cancel the extra requests or reject the result |
| Rounds in one tool call | Nine | The tool call can fail |
| Requests in one tool call, all rounds added together | 10 | Claude can cancel further requests without showing them |

The ceilings apply together and don't multiply. Nine rounds of four requests each would come to 36 requests, far beyond the total of 10. Three rounds that carry four, four and two requests fit every ceiling. Three full rounds of four add up to 12, so the last requests can be canceled before the person ever sees them.

The consequences differ as well. Too many rounds puts the entire tool call at risk, too many requests in one result puts either the extras or that result at risk, and too many requests overall leads to cancellations that the person isn't shown.